**I assumed Helm 3 is too old now, so I'm budgeting time to adopt Helm 4 before our self-hosted Claude Managed Agents sandboxes go to Agent Sandbox `v1beta1` on GKE. Correct?**

No, Helm 3 is accepted for this move, so you can stay on it. The requirement is either Helm 3 or Helm 4.1.1 or later. If you do switch to Helm 4, make sure you land on 4.1.1 or newer, because Helm 4 releases before 4.1.1 fall outside the requirement.

Check access as well as tooling. Whoever runs the move needs cluster administrator rights. The procedure goes beyond one namespace: it patches Agent Sandbox objects across the whole cluster and edits the status of four custom resource definitions.